Claude Cowork's memory runs in both directions with Claude chat. When Cowork runs a task in the cloud, whatever Claude remembers from the user's chats is available to it, and things that come up during Cowork work carry back to chat. Anthropic, which described this on August 25, 2026, says the shared memory leads to less re-explaining and more picking up where the user left off.